Maximum size per image in Claude vision varies with the platform. The Claude API allows 10 MB for each image, measured base64-encoded, and Claude Models on Google Cloud (Google managed) has the same 10 MB base64-encoded allowance. Amazon Bedrock permits half as much, at 5 MB base64-encoded. For uploads on claude.ai, the figure is 10 MB. These values apply to one image at a time and are separate from the size limit on a whole request.